**Self-hosted runner log text: breaking change in 2.1.352**

The self-hosted runner's log text changed in a breaking way in Claude Code 2.1.352 (December 17, 2026), so alerts built on it need updating. The phrases `may be severed` and `NOT reaching the child` were removed. Alerts should look instead for `WARNING` lines that contain one of these phrases:

```
NOT delivered
never acked
```